A management consultant preparing slides for a logistics client had one headline number: 57% of organizations use AI agents for multi-step work. The client asked what that work actually looked like, and whether most of it crossed team boundaries.

The 2026 State of AI Agents Report from Anthropic splits that 57% into three groups. The largest, 29% of organizations, ran multi-step workflows inside a single department. Another 16% ran them across functions or as end-to-end processes, spanning multiple teams or business functions. The remaining 12% had agents that performed multi-step workflows and operated autonomously on complex tasks with limited human oversight. The three add up to the 57% total, so the consultant could tell the client that department-level workflows were the most common form.